**Q: I'm new to this. My Zoom Video SDK web app needs a signature, so I figured I'd put `sdkSecret` in the frontend bundle and generate it in the browser. That's fine, right?**

No. The Video SDK forum-questions reference in the Zoom plugin, part of Anthropic's knowledge-work-plugins repository, says that Zoom Video SDK signatures must be generated server-side and that `sdkSecret` must not be shipped to clients. A browser bundle is client code, so the secret does not belong there. Generate the signature on your server, and keep `sdkSecret` on the server too; the reference also marks it "server only" in its list of inputs. It labels signatures a common failure point, so this is an area worth getting right early.